**Q: Should I keep passing the most recent token on later user messages, so that Claude remembers the long answer?**

No. In Resumable Messages (beta header `resumption-2026-10-08`), a resumption token continues a paused turn, and a finished turn has nothing to continue. When the response ends with a value such as `end_turn`, add its `content` to the one `assistant` message that already holds the turn's earlier blocks. Then send the next `user` message with no token:

```json
[
  { "role": "user", "content": "Write a 20,000-word guide to caching." },
  { "role": "assistant", "content": [
    { "type": "thinking", "thinking": "", "signature": "EqQBCgIYAhIM..." },
    { "type": "text", "text": "Caching is..." }
  ] },
  { "role": "user", "content": "Summarize chapter two." }
]
```

One rare exception applies: at `schema_enforcement_failed`, discard that response instead of appending it, and don't run its tool calls.